`reference/parametric-check.md` belongs to the `design-space-explore` skill of the Claude for Manufacturing plugin and is loaded at Step 2. The instruction attached to it is unconditional: "always, before generating anything". The skill checks first whether the parameters an engineer wants to vary actually drive the Autodesk Fusion model's geometry, and it stops without producing variants if they do not.